**Go says `unknown field` for `OfBetaManagedAgentsAgent` on my laptop, yet the same line compiles for a colleague. We both use v2 of Anthropic's Go SDK.**

You probably have different v2 releases. The latest version drops a stray `s` from six beta union field names, and older v2 versions keep it:

| Older v2 | Latest |
| --- | --- |
| `OfBetaManagedAgentsAgents` | `OfBetaManagedAgentsAgent` |
| `OfBetaManagedAgentsAdvisors` | `OfBetaManagedAgentsAdvisor` |
| `OfBetaManagedAgentsMultiagentSelfs` | `OfBetaManagedAgentsMultiagentSelf` |
| `OfBetaManagedAgentsAgentWithOverridess` | `OfBetaManagedAgentsAgentWithOverrides` |
| `OfBetaManagedAgentsModelConfigsEffortBetaManagedAgentsEffortLevel` | `OfBetaManagedAgentsModelConfigEffortBetaManagedAgentsEffortLevel` |
| `OfContainers` | `OfContainer` |

Constructors named after the first two fields lose the `s` as well, and the other four have no constructor in v2. Whenever Go reports one of these names as `undefined` or as an `unknown field`, try the other spelling. The non-beta `MessageCreateParamsContainerUnion` still uses `OfContainers`.